Francisco Ochieng moves his application to a Claude Platform Workspace that an administrator created for him, and inference requests that worked elsewhere are now rejected. One thing to check is whether the Workspace has a user profile attached. The `BetaWorkspace` object returned by the Claude API's beta Create Workspace endpoint (`POST /v1/organizations/workspaces`) shows this in `user_profile_id`: it holds the ID of the attached user profile, or `null` when there is none. If a profile is attached, every inference request through that Workspace must name that profile, and the API rejects a request that names no profile or a different one. Francisco asks the administrator for the `user_profile_id` value and makes his requests name it, since the profile can't be replaced or removed from the Workspace later.